Luis supports an aerospace supplier whose Microsoft tenant is GCC High. He set `inferenceGatewayOidcAuthFlow` to `broker` in Claude Desktop on 3P, copying a setup that worked at his previous employer's commercial tenant, and wonders why it doesn't carry over.

The reason is the sign-in host. For Microsoft Foundry, LLM gateway, Amazon Bedrock, Workforce Identity, and managed MCP servers, the app asks the OS identity broker (the operating system's built-in Microsoft sign-in component) to sign in at `login.microsoftonline.com`. GCC High and DoD tenants sign in at `login.microsoftonline.us`. Brokered sign-in for those five features therefore works only with commercial and Microsoft 365 GCC tenants, and Luis's gateway should sign in through the system browser.

The local Microsoft 365 connector is exempt from this limit, because it signs in at the host that its `azureCloud` setting selects.